It is 8:30 in the morning, and an account executive has a call with a manufacturing customer at ten. He needs background on the customer, a look at where his open deals stand, and a way to record what changes after the conversation, and he would like to do it all in one place.

Salesforce in Claude, a generally available plugin on Claude Team and Enterprise plans, covers these tasks. It lets users do four things from Claude: research accounts, get ready for calls, check their pipeline, and update Salesforce. He can research the manufacturer's account and prepare for the ten o'clock call, check his pipeline, and update Salesforce afterward from Claude. To use it, his admin must have connected Salesforce for the organization, and he adds the plugin from Customize > Plugins and signs in with his own Salesforce account.